An employee who needs to log mileage, request a new card or find out where a payment or approval stands can do so by talking to Claude. Submitting expenses and reimbursements works the same way, as does checking card balances and limits, and receipts that are snapped in are matched automatically. These conversational employee tasks come from the Payhawk plugin, a spend management listing in the Claude marketplace.